The held-away alts check is a lightweight step in the pre-meeting skill of Claude for Financial Advisors. It sends one extra `source-extract` subagent read to each connected alternative-investments platform (for example CAIS, iCapital or Addepar) whose holdings the prep doc does not already read. A platform already read is skipped, since its holdings report its alts through lookthrough. Claude must search for each platform by its own name before deciding none is connected. Where the need depends on which system the advisor names as book of record, the read waits for that answer and goes out only if the platform's holdings remain unread.